At a food bank, one volunteer writes the code for the shift roster and another looks after its connector listing on claude.ai with her own Claude account. They want new helpers to register as they add the connector in Claude, and they need to know who must hold which access.

Sign-up from a connector has two prerequisites about people. The developer needs the Admin role in a Claude Console organization, and the OAuth app is set up in the Claude Console. For testing and review, a Console Admin must also manage the listing on claude.ai with the same Claude account. An Admin on one account and a listing manager on another doesn't meet that.

Before testing, the volunteers arrange for one account to hold both duties. Signing in with Claude is a Beta Service, and its behavior can change.